What one model cost in a particular month, or how spending on all models together moved from day to day, is reported in the Claude Console. A daily cost chart tracks spending over time, while selectors pick the month and either a single model or every model combined. Developer, Billing, and Admin users get this view at platform.claude.com/cost, the Cost page.